A customer calls a support specialist at a payments company, and she needs to pull up the record of their business. She remembers only part of the company's name, though a colleague says it was tagged during onboarding.

With the Middesk plugin for Claude, the lookup component handles this request. Lookup finds businesses in the user's Middesk account and reports on them, and it can search three ways: by name, by tag, or by external ID. She can start from the name or the tag, whichever she has. Once she indicates which business she means, lookup gives full detail on it, including its status, addresses, formation, and review. The search covers businesses in her own Middesk account.